Someone who has built a data story in Claude and wants to pass it along may need a PDF, a page that can be shared, a slide deck or a workbook. All of these are export options of the Zebra BI plugin in the Claude marketplace: PDF, a shareable artifact page, and PowerPoint and Excel files with live Zebra BI visuals.